The scheduled read loop for Security posture activities pages through `GET /v1/compliance/activities` in the Compliance API. It stores each activity in `page.data` whose `id` is new and ends when `has_more` is false. Otherwise it sends `page.last_id` as `after_id`, which with `order=asc` returns the next page of newer activities. In pseudocode:

```text
query = activity_types[]=org_security_control_attestation_updated
      & created_at.gte={now - 4 hours}
      & order=asc
      & limit=5000
cursor = null
loop:
  if cursor is null:
    page = GET /v1/compliance/activities?{query}
  else:
    page = GET /v1/compliance/activities?{query}&after_id={cursor}
  for activity in page.data:
    if activity.id is not in stored_ids:
      store(activity)
      add activity.id to stored_ids
  if not page.has_more: break
  cursor = page.last_id
```